Recruiters who keep their data in Manatal and want to reach it from Claude can use a plugin offered in the Claude marketplace. Its tagline reads "Your AI recruiting assistant, inside Manatal," and its stated aim is to "Bring Manatal into Claude." That plugin is the Manatal plugin, whose page is claude.com/marketplace/plugins/manatal.